Self-hosted Managed Agents under Legacy ZDR form the one case in which Claude Managed Agents outcomes escape a general ineligibility. For any other setup, an outcome-oriented session (one that revises its work until a rubric is satisfied or iterations run out) does not qualify. The eligibility in question is zero data retention, shortened to ZDR. Outcomes, which are in beta on Claude Platform, are therefore listed as not eligible for ZDR apart from that exception.